**How to Get Access to the Claude Enterprise Plugins API**

The Plugins API is Anthropic's interface for managing an organization's Claude plugins from the organization's own tools. It is offered to eligible Claude Enterprise organizations, and setup centers on one credential, an Enterprise Admin API key.

1. **Ask the primary owner to create the key.** Anthropic's instructions assign this step to the organization's primary owner, so an admin who wants to use the Plugins API begins with a request to that person.

2. **Create it in the right place.** The primary owner makes the Enterprise Admin API key in Organization settings > API.

3. **Choose the permissions.** Two permissions apply to plugins:

```
read:plugins
write:plugins
```

The first, `read:plugins`, is for viewing plugins. The second, `write:plugins`, is for publishing, setting versions, or changing access.

4. **Match the permissions to the job.** A tool that views plugins needs `read:plugins` on its key. Any tool that publishes a plugin, sets a version, or changes access needs `write:plugins`.

Beyond changing plugins, the Plugins API supports two kinds of inspection. It can download a plugin version's files so that an admin can review them. For an organization considering a Git marketplace, it can check what that marketplace contains before the admin connects it.